No administrator has to grant access before developers in an organization can give Claude web search, since the feature starts out enabled and stays that way until someone turns it off. A Messages API request only needs the `web_search` tool in its `tools`. An administrator who wants to narrow the set of domains being searched, or shut web search off for the organization, makes that change in the Claude Console at platform.claude.com/settings/capabilities.